**One link and one consistent way to ask**

When the answer to "how do I…" depends on who happens to be in the channel, engineers get uneven help. An "Ask the Company" agent in Claude Cowork addresses this in two ways. To give everyone in the organization a single link for questions, publish the agent as an artifact after it handles your test questions well. To have all engineers work from the same sources, routing table and confidence rules, share the `/ask-the-company` skill workspace-wide.